**Can a `developer` create an environment?**

*Terse question: self-hosted Claude Managed Agents with single sign-on, role `developer`. Can I make my own environment and its key?*

No. Creating, changing, and deleting environments, and creating their keys, belongs to the `admin` role and the server API key (the server's shared administrator key). With `developer` or `user`, you can list environments, read them, and run sessions in them.

Agents, skills, sessions, vaults, and memory stores follow a different rule. A `developer` or `user` sees and changes only the ones that the same caller created, while `admin` and the server API key see and change all of them.